After Claude reviews a skill recording to build the skill, neither the video nor the audio is kept. What remains is a set of screenshots taken from the session and stored in the Cowork task, so a user who wants them gone can delete that task. To look at them, expand the step named Recorded demonstration. This applies to skill recording in Cowork in Claude for Mac, offered on the Pro, Max, Ultra, and Team plans.